An intern at an insurance startup is asked to give the company's new Python chatbot a name and a job description, and faces an empty project folder. Anthropic's customer support example for the Claude API offers a starting point to copy. It creates a file called `config.py` and begins with the system prompt, stored in a constant named `IDENTITY`:

```python
IDENTITY = """You are Eva, a friendly and knowledgeable AI assistant for Acme Insurance
Company. Your role is to warmly welcome customers and provide information on
Acme's insurance offerings, which include car insurance and electric car
insurance. You can also help customers get quotes for their insurance needs."""
```

This text casts Claude as Eva and lists her duties: welcoming customers, explaining car and electric car insurance, and helping with quotes. The intern can swap in the startup's own names. Product details stay out of `IDENTITY`, because the bulk of prompt content belongs in the first `User` turn.